**Q:** Launch is close, and I'm unsure whether our landing page wording complies with the Claude branding rules. The product integrates Claude Managed Agents. Where do I ask?

**A:** Contact the Anthropic sales team at https://www.anthropic.com/contact-sales, which is where questions about branding compliance for Claude Managed Agents (beta) go. Check the wording against the rules first, since they may settle it. The allowed forms are "Claude Agent", "Claude" within a menu already labeled "Agents", and "{YourAgentName} Powered by Claude" for an existing agent name. Not allowed are "Claude Code", "Claude Code Agent", "Claude Cowork", "Claude Cowork Agent", and Claude Code-branded ASCII art or visuals that mimic Claude Code. If your page still sits in a gray area after that check, take it to the sales team.